A wedding-planning assistant on Claude Sonnet 5.5 used to re-render its system prompt with the latest guest count on every request. The developer stopped doing that and wants evidence from the eval suite that the repair is complete.

The edit mattered because of preserved thinking: each `thinking` block's `signature` records the system prompt, tools and messages before it, and the Claude API requires a match on replay. Run the repaired harness on the frozen test slice with `drop_block`, which drops mismatched reasoning instead of failing the request, set in the eval runner only. The fix is validated when `input_transformations` shows no `prefix_binding_mismatch` entries and the score is within noise of the original harness's baseline. Model-check entries, from the separate test of whether the current model can read a block, are counted apart from that zero. A zero means something only if the slice replays thinking on most turns.